**Seeing what is inside one folder on a connected server**

Tomás connects his TypeScript Agent SDK agent to an MCP (Model Context Protocol) server that exposes design specs in folders, and he maintains a handwritten index of them in the prompt.

The tool named `ReadMcpResourceDirTool` (input type `ReadMcpResourceDirInput`) lists the direct children of a directory resource. It takes two strings, `server` and `uri`:

```json
{ "server": "specs", "uri": "<URI of the directory resource>" }
```

The listing isn't recursive, so the contents of subfolders don't appear in it. The tool is usable only against a server that has declared support for directory listing. Not every session has directory listing enabled either. When it is off, the call returns an empty `resources` list and the `error` field says that directory listing isn't enabled, so Tomás reads `error` before concluding that a folder is empty.